`anthropic-version` and `anthropic-beta` are the two optional headers listed for the Claude Tag Update Slack Workspace endpoint, a beta part of the Claude API at `POST /v1/organizations/claude_tag/slack_workspaces/{id}`. The first is a string, and the second is an array of `AnthropicBeta` values. The endpoint's example request sends both of them:

```
anthropic-version: 2026-10-21
anthropic-beta: experimental-claude-tag-2026-10-21
```